`FileNotFoundError` and `Connection closed` are two common error messages in the Python tutorial client for the Model Context Protocol (MCP). On `FileNotFoundError`, ensure that the command that starts the server, such as `uv` or `node`, is available. On `Connection closed`, check the server path, and run the server command directly to see whether the server starts.